**Does running Claude Managed Agents on our own server mean learning a different API?**

*My team is moving from Anthropic's hosted Managed Agents service to a self-hosted server. I assume there's a separate client library for that?*

There isn't one. A self-hosted Claude Managed Agents server speaks the same API as the hosted service, and your code reaches it with the tools you already use: the official SDK, cURL, or the `ant` command-line tool.

Exactly two settings differ. The base URL becomes the address of your own server, and the credential you send is your server API key, which takes the place of a Claude API key. If someone else operates the server, ask them for its address and for how to authenticate.